**Q: Max duration for a running async tool call? Claude Messages API. Jobs can take 40 minutes.**

The API doesn't measure a timeout for a running call, so it has no clock counting against your job. It also keeps no connection open during a wait. After you send the `tool_result` with `status: "running"` and receive Claude's response, that request is over, and the next one starts when your application sends it.

This also means that the API won't notice a job that never finishes. It reads a call's state only from the conversation, where the call counts as running until its final result is in `messages`. Your application runs the work, does the waiting and sends the result.